**Unrecognized values in the Plugins API**

The unrecognized-values rule of the Plugins API, which manages plugins in Claude Enterprise organizations, says that every string value might gain new values at any time. It covers component types, `reach`, scan fields, the marketplace `source` field, and error codes. A client that meets a value it does not recognize should treat it as it would any unknown string rather than failing.